`schedule` is the attribute of the `anthropic_beta_deployment` data source, in the Anthropic Terraform provider, that describes a deployment's recurring cron schedule. Its presence enables scheduled execution, and null means the deployment is manual-only. Inside it is a nested `cron` object with four read-only attributes: `expression`, `timezone`, `last_run_at` and `upcoming_runs_at`. The first three are strings and the last is a list of strings.